Typing a live-preview stream URL for Claude Managed Agents into a terminal calls for one precaution: wrap the URL in quotes, or replace the square brackets with `%5B%5D`. Left bare, `[]` is read by the shell as a glob pattern. The precaution applies equally to the session-level stream, `GET /v1/sessions/{id}/events/stream`, and to a single thread's stream, `GET /v1/sessions/{sid}/threads/{tid}/stream`, since both can preview output while the model generates it. The brackets come from the name of the opt-in query parameter, `event_deltas[]`.